Picture an agent definition that names a domain the operator hasn't allowed on a self-hosted Claude Managed Agents server. The server won't save that agent. If a conflicting agent already exists, it needs updating before any sessions are started with it. Both rules come from the server-wide web tool limits, which are set with `web_tools.allowed_domains`, `web_tools.blocked_domains` and `web_tools.max_content_tokens`.